A bootcamp graduate on her first job is asked to get a shopping assistant demo running by lunch. She has Claude Code signed in on her laptop but no API key, and she wonders whether she must install a separate command-line tool as well.

For the `shopping_agent_sdk` package in Anthropic's `anthropics/commerce-agents` repository, one script installs the package with its dependencies:

```bash
scripts/install.sh
```

The command-line tool needs no separate step, because `claude-agent-sdk` bundles the CLI that it starts. Credentials can be either `ANTHROPIC_API_KEY` or an already authenticated Claude Code installation, so her existing sign-in is enough. If her company later runs the agent on another platform, the selection is made through the CLI's environment, and `docs/deployment.md` in the repository describes how.